Building a deck from a client template, making targeted edits to slides that already exist, and generating a first-pass presentation from scratch are three jobs Claude can do from the PowerPoint sidebar. Before it creates new work in-line, Claude reads the existing layouts, fonts, and masters. The Anthropic product that does this, launched as a research preview in beta on February 5, 2026, is Claude in PowerPoint.